An on-call bot for a translation agency should answer chat questions such as "what jobs exist for the subtitle agent right now?" without being able to pick any of them up.

Read access to environments on Claude Platform on AWS comes from two AWS IAM actions. `aws-external-anthropic:ListEnvironments` authorizes `GET /v1/environments`, so the bot can find the environment in question. `aws-external-anthropic:GetEnvironment` authorizes reading that environment and its work items:

```text
GET /v1/environments/{id}
GET /v1/environments/{id}/work
GET /v1/environments/{id}/work/{work_id}
GET /v1/environments/{id}/work/stats
```

The work list and the stats route both sit under `GetEnvironment`. Polling for work (`GET /v1/environments/{id}/work/poll`) is authorized by a different action, `ProcessEnvironmentWork`, which is meant only for principals running self-hosted workers, so the bot goes without it.